Bertrand keeps his legal work in separate matters and wants to know which one a vendor review will draw on and where the result lands. The vendor-ai-review skill in Anthropic's ai-governance-legal plugin (claude-for-legal repository) tells Claude to check `## Matter workspaces` in the practice-level CLAUDE.md. If `Enabled` is `✗`, the default for in-house users, practice-level context is used. If workspaces are enabled but no matter is active, Claude asks him to say `practice-level` or to run:

```
/ai-governance-legal:matter-workspace switch <slug>
```

With an active matter, Claude loads its `matter.md` for context and overrides and writes outputs here:

```
~/.claude/plugins/config/claude-for-legal/ai-governance-legal/matters/<matter-slug>/
```

Claude is instructed never to read another matter's files unless `Cross-matter context` is `on`.